A designer who codes prototypes with Claude Code wants IDs from the conversation to open in a desktop app. He added an entry to `footerLinksRegexes`, the user or managed setting that turns regex matches in turn output into clickable badges in the footer. His template used his studio's private `studio://` scheme, which falls outside what Claude Code permits.

A badge URL must use `https`, `http`, or one of the recognized editor and workspace deep-link schemes: `vscode`, `vscode-insiders`, `cursor`, `windsurf`, `zed`, `jetbrains`, `idea`, `slack`, `linear`, `notion`, or `figma`. He can point the `url` template at an `https` address or at one of those listed schemes.

Length is bounded as well. Claude Code drops any constructed URL longer than 2048 characters, so his `pattern` should capture a short ID and leave long blocks of text alone.